**Q: What do the tool names look like in Resend's connector for Claude?**

The tools of the Resend connector in the Claude marketplace have hyphenated verb-noun names: an action comes first, followed by the thing it acts on. Examples include:

```
add-contact-to-segment
cancel-email
compose-broadcast
compose-template
create-api-key
create-automation
create-broadcast
create-contact-import
create-domain-claim
create-webhook
duplicate-template
get-automation-runs
```

The pattern makes each tool's job readable from its name. `cancel-email` cancels an email, `duplicate-template` copies an email template, `create-contact-import` sets up a contact import, and `get-automation-runs` retrieves the runs of an automation. Some verbs recur across several objects, as `create` does with API keys, automations, broadcasts and webhooks, and as `compose` does with broadcasts and templates.